`processing_status` reports the processing state of a Message Batch, a set of Messages requests submitted together to the Claude API. The field appears on the `BetaMessageBatch` object that the beta `POST /v1/messages/batches` endpoint returns, and it takes exactly one of three string values: `"in_progress"`, `"canceling"` or `"ended"`. It describes the batch as a whole, while `request_counts` tallies the individual requests by status.